Priya builds a document-storage server and wants AI agents to browse its folders the way they would browse a disk. She would like to raise her ideas with the people steering that effort in the Model Context Protocol (MCP), but she doesn't know who they are.

The body she is looking for is the MCP Filesystems Working Group, which aligns MCP Resources (content addressed by URI) with general filesystem semantics. It has three Leads:

- Sambhav Kothari of Bloomberg, GitHub handle @sambhav
- Ola Hungerford of Nordstrom, GitHub handle @olaservo
- Daniel Temesgen of Bloomberg, GitHub handle @DanielTemesgen

The charter records the term of each of the three as "Initial". Two Leads come from Bloomberg and one from Nordstrom.